"If the agent prints its environment into a report, who ends up paying?" The question comes up while a team reviews a browser-automation agent that runs in one sandbox per pest-control company. A shared credential would expose far more than a single account.

With Linked billing on Claude Platform, every linked customer comes with an OAuth access token able to bill that customer and no one else. Placing it in the sandbox means a bug or leak there can charge only that one company. The token remains a secret, though. Anyone holding it can run up that company's bill until the token expires, and an access token lasts at most 1 hour. If one does leak, unlink the customer first and then link them again. These tokens come from Claude Platform OAuth, a Beta Service whose behavior can change.